Auto mode on a gateway depends, for as long as its built-in check has not ended, on which models Claude Desktop on 3P has been configured with. One way to satisfy it is to include `claude-sonnet-5`. The other is an Opus or older Sonnet entry tagged by tier, meaning marked with the Claude tier it stands in for. Either kind of entry goes in the `inferenceModels` key, the app's model list.